**Q: A colleague mentioned a Code with Claude session called "Picking the Right Model." What is it actually trying to teach?**

The session's goal is to show how Claude Code can use a SKILL, meaning a folder of instructions with a `SKILL.md` entrypoint, to do two jobs on an LLM evaluation suite. First, Claude Code audits an existing eval for reliability issues. Second, it sweeps that eval across models and across inference parameters, specifically extended thinking and effort. The sweep is meant to find the configuration that gives the best quality per dollar and the best quality per second for your task. Anthropic publishes the materials in the `rightmodel/` folder of anthropics/cwc-workshops.